# Troubleshooting Claude Tag in a support escalations channel

Claude Tag is Claude added to a channel as @Claude. These entries cover a channel where it is meant to triage escalations by setting a severity and an owner on each one.

**New escalations get no triage unless someone tags Claude.**
Check whether the channel's Respond automatically setting is off. While it is off, an escalation reaches Claude only when a person tags Claude in that escalation's thread. Anyone in the channel can turn it back on. Also confirm the parts of the setup: the ticketing tool is connected, Claude has been given triage as a standing responsibility, and proactive replies are on for the channel, which lets Claude triage without a tag.

**Claude assigned the wrong severity or owner.**
Reply in the escalation's thread with the right value. A reply saying that a ticket is a P2 because the customer cannot onboard a new team is a typical case, and Claude makes the fix from it. Anyone in the channel can post such a correction.

**You want a correction to apply beyond one thread.**
Ask Claude to remember it. When asked, Claude stores the correction for the channel using channel memory.

**The P1 contact is mentioned more often than they want.**
Claude mentions people only when its instructions tell it to, so the remedy is to change the instruction. The person who receives the pages for P1s, the urgent escalations, can reply under any of Claude's posts and ask to be mentioned only when a decision is needed. More generally, any channel member can change when Claude alerts a person.